Non-standard redirect URIs for `cma-server-admin login`, the terminal login to a self-hosted Claude Managed Agents server, come up in two provider cases. Each replaces `http://127.0.0.1/callback` and pairs with a flag that developers add:

* **Microsoft Entra ID:** the administrator registers `http://localhost/callback`, and developers add `-listen localhost:0`.
* **A provider that requires the port in the redirect URI:** the administrator registers a URI with a fixed port, such as `http://127.0.0.1:8123/callback`, and developers add `-listen 127.0.0.1:8123`.